# Case study: adding a visual check to a desktop app's repair agent

A small studio maintains a desktop drawing program and uses a Claude API agent to fix layout bugs. The agent began with the standard software-development pair: the text editor tool for reading and modifying files, and the bash tool for running tests and build commands. It inspected the code, made an edit, ran the tests and repeated.

One need remained. After a fix, someone still had to open the program and look at whether the toolbar was drawn properly. Visual verification is one of the situations that the computer use tool is meant for, along with legacy software lacking an API and workflows across several desktop apps. The browser use tool (`browser_toolset_20260801`) would have been the closer fit had the interface lived inside a web browser, but this one is a desktop window. The studio extended the array:

```json
{
  "tools": [
    { "type": "text_editor_20250728", "name": "str_replace_based_edit_tool" },
    { "type": "bash_20250124", "name": "bash" },
    { "type": "computer_toolset_20260801" }
  ]
}
```

The third entry is shorter than its neighbors. It has no `name` and no display dimensions, because coordinates refer to the pixel space of the screenshots that the studio's application sends back. Individual actions can be turned off through the entry's `configs` field.

A developer asked whether computer use could replace the other two tools, with Claude typing into an editor on screen. The team declined on grounds of speed. Computer use is the slowest option because Claude typically needs a new screenshot after every batch of actions. Editing and testing were already covered by narrower tools, so the desktop was reserved for the final look.